# Worked example: following one request through an Agent SDK trace

A request handler has an OpenTelemetry span active when it calls `query()` in the Claude Agent SDK. Beta tracing is on (`CLAUDE_CODE_ENHANCED_TELEMETRY_BETA=1` with a trace exporter). During the turn, the agent runs a build script through the Bash tool and then delegates a review to a subagent through the Agent tool. The build script emits OpenTelemetry spans of its own. The trace reads from the top down as follows.

**The handler's span sits above the run.** Because it was active at the call, the SDK placed `TRACEPARENT` and `TRACESTATE` in the Claude Code CLI's environment, and the agent run attached beneath it.

**Next comes `claude_code.interaction`.** It covers the single turn from prompt to response, and the turn's `claude_code.llm_request` and `claude_code.tool` spans are its children.

**The Bash call is a `claude_code.tool` span.** Its child `claude_code.tool.blocked_on_user` represents the permission wait, and its child `claude_code.tool.execution` represents the command running. With trace-context propagation enabled, the CLI hands `TRACEPARENT` on to each Bash and PowerShell command, so the build script's spans appear under that execution span.

**The Agent call is another `claude_code.tool` span.** Under its `claude_code.tool.execution` child sit the subagent's own `llm_request` and `tool` spans.

The handler, the main agent, the build script and the subagent therefore share one trace. If the request was slow, the span durations show whether the time went to the permission wait, the script or the delegated review. These span names belong to a beta and may change between releases.